When a colleague left a knitting-pattern assistant project, the team revoked his credentials. The next morning, the script that fetches flagged messages began failing as unauthorized, and running it again changed nothing.

A 401 on a message read, meaning a Safety Cases API request to read a flagged message, says that the credential is invalid, expired, or revoked. The remedy in all three cases is to get a new one.

This team is on Claude Platform, where the credential for message reads is an access token for flagged messages. After getting a fresh token, they should look at the script's environment. If `ANTHROPIC_AUTH_TOKEN` still holds an old token, it needs to be unset:

```bash
unset ANTHROPIC_AUTH_TOKEN
```